**Remote Control throws an error mentioning our gateway, and `/design-sync` doesn't work either. Related?**

Yes, both are known limitations of Claude Code sessions connected through the Claude apps gateway, the self-hosted service that signs developers in with corporate SSO and routes inference to the organization's provider.

Remote Control is not available on these sessions. The Claude Code CLI shows an error that names the gateway, which is the message you are seeing.

The `/design-sync` command is unavailable as well. It needs claude.ai, and the CLI doesn't contact claude.ai during a gateway session. Claude Code uses one sign-in at a time, and a gateway sign-in takes the place of a Claude for Teams or Enterprise login.